The comps-analysis skill in Anthropic's anthropics/financial-services repository has two core ratios that are always calculated as spreadsheet formulas, Gross Margin and EBITDA Margin, and three optional ratios included if relevant. FCF stands for free cash flow. Using row 7 as its example:

```excel
Gross Margin (F7): =E7/C7
EBITDA Margin (H7): =G7/C7

FCF Margin: =[FCF]/[Revenue]
Net Margin: =[Net Income]/[Revenue]
Rule of 40: =[Growth %]+[FCF Margin %]
```

The skill's "Golden Rule" keeps ratios simple: each should be something divided by revenue or by another value from the same sheet.